Gareth has moved to a new office whose network sends traffic through a proxy, a go-between server that handles outbound requests. He starts his usual setup for reaching his coding session from other devices, Claude Code Remote Control, and gets an unfamiliar reply:

```
The answer was not the server's. A proxy may have answered in its place.
```

Claude Code is telling him that the response did not come from the server it expected, and that a proxy may have produced it. The fix has two parts. First, Gareth checks that the proxy or network lets `api.anthropic.com` through, which in his office means asking the network administrator about that host. Second, once the host is reachable, he runs the command again:

```
claude remote-control
```